**Q: Our intermediate Zoom SDK version is a bit flaky, but it's only a stepping stone. Can we push on to the next version and test everything at the end?**

Not under the SDK Upgrade Workflow in the partner-built Zoom plugin (anthropics/knowledge-work-plugins). It calls each upgrade stage a hop and states: "Do not skip to next hop if the current hop is unstable."

Every hop is validated before continuing. The minimum validation set covers:

- SDK init/auth
- The join/start/session entry flow
- Core media flows (audio/video/share), if applicable
- Critical product-specific features used by the customer
- Cleanup/leave/disconnect behavior

Because this is a minimum, it describes the least that gets checked on each hop. A flaky intermediate version counts as an unstable hop, so the upgrade stays there until that is resolved.